**Will Argo CD get in the way of a database restore?**

*We run self-hosted Claude Managed Agents on Kubernetes through Argo CD. I figured I could leave auto-sync on during the restore, since the work is mostly in Postgres. Any problem with that?*

Yes, so disable automated sync before you swap the restored database in for the current one. The swap requires stopping the dispatcher, the sandbox pods and the servers. A tool such as Argo CD that manages the deployment can revert your changes and bring back the components you just stopped.

Keep automated sync off until two conditions both hold: the whole deployment is running again, and the source that the tool syncs from matches what you actually deployed.